**We already manage our Claude Console org in Terraform. That's the same org as our Enterprise one, so the existing provider block covers Claude Tag too, right?**

No, those are two different organizations. A Claude Console organization is separate from a Claude Enterprise organization, and the Claude Tag API (in beta) is available only to the Enterprise kind.

You can still manage both with the Anthropic Terraform provider. Use its multiple identities feature and write a provider block for each organization: keep the one you have for the Console organization, and add another for the Enterprise organization. The Enterprise block takes that organization's ID in `organization_id` and needs an Enterprise Admin API key that belongs to it.